**Sessions lack features after an upgrade. Could our sandbox image be the cause?**

*We upgraded self-hosted Claude Managed Agents on Kubernetes last week. Some sessions won't start and others seem to be missing features. We built our own sandbox image months ago and haven't touched it, since I figured it was independent of the server release.*

The image is a likely cause, and it isn't independent of the release. With an outdated sandbox image, sessions can lack features or fail to start.

Open `kubernetes/sandbox/Dockerfile` in the new release's archive and compare it with your own Dockerfile. Then rebuild your image and push it. A Kubernetes deployment with its own sandbox image needs this comparison and rebuild on every upgrade, so add it to your checklist and do it while the old release is still running next time.